The standard bank reconciliation format in the `reconciliation` skill of Anthropic's finance plugin (anthropics/knowledge-work-plugins) adjusts the bank statement balance and the general ledger (GL) balance separately, and the two adjusted results should differ by $0.00.

```
Balance per bank statement:         $XX,XXX
Add: Deposits in transit            $X,XXX
Less: Outstanding checks           ($X,XXX)
Add/Less: Bank errors               $X,XXX
Adjusted bank balance:              $XX,XXX

Balance per general ledger:         $XX,XXX
Add: Interest/credits not recorded  $X,XXX
Less: Bank fees not recorded       ($X,XXX)
Add/Less: GL errors                 $X,XXX
Adjusted GL balance:                $XX,XXX

Difference:                         $0.00
```